**Q: Service tiers in beta Analytics: just standard, priority and batch?**

There are six, not three. The Claude API's beta organization Analytics reference defines `BetaAnalyticsServiceTier` as one of these strings:

- `"batch"`
- `"flex"`
- `"flex_discount"`
- `"priority"`
- `"priority_on_demand"`
- `"standard"`

The three you named are all valid, but the list also has `"flex"`, `"flex_discount"` and `"priority_on_demand"`. If your code maps service tier values to labels or sums them by tier, it should handle all six, and it should treat `"priority"` and `"priority_on_demand"` as distinct values, as it should `"flex"` and `"flex_discount"`.